**Sizing `max_tokens`**

The Claude API's `max_tokens` parameter works as a backstop, not a tuning knob. Set it to the largest legitimate response your task produces, plus some headroom. At that size it catches the occasional runaway job and leaves everyday output alone. It is unsuited to shaping length because the model is never shown the value, and a response that reaches it is simply truncated with `stop_reason="max_tokens"`.